**`allowManagedPermissionRulesOnly` and plugins mounted by Claude Desktop**

`allowManagedPermissionRulesOnly` is set in an organization's managed settings for Claude Code. Claude Code 2.1.305 (October 20, 2026) changed its effect on plugins that Claude Desktop mounts by path: when the organization sets it, those plugins no longer keep their `allowed-tools`. The change was described for path-mounted plugins from Claude Desktop under that managed setting.